User-defined client tools are Claude API tools for which the developer writes the schema, runs the code and returns the results. They are the approach for custom business logic, internal APIs and proprietary data. The application handles execution and also drives the agentic loop: while `stop_reason` is `"tool_use"`, it runs the tools named in the `tool_use` blocks and sends the outputs back as `tool_result` blocks.